**Q: I do most of my cloud work in Azure. Is there anything on the Claude marketplace that hooks Claude up to it?**

Yes. The Claude marketplace lists a plugin called Azure MCP Server, found at claude.com/marketplace/plugins/azure-mcp-server. Its one-line description reads: "Provides Model Context Protocol (MCP) integration and tooling for Azure." MCP stands for Model Context Protocol, whose specification is published at modelcontextprotocol.io, and the plugin implements that specification to connect AI agents with Azure services. So the plugin supplies two things for Azure users: the MCP integration itself and the Azure tooling that comes with it. The Azure MCP Server page on the marketplace carries an "Add to Claude" link, which opens in a new tab.